**Which models accept output-300k-2026-03-24?**

Nine Claude models support up to 300k output tokens with the `output-300k-2026-03-24` beta header, and the higher limit applies on the Message Batches API:

- Opus: Claude Opus 5.5, Claude Opus 5, Claude Opus 4.8, Claude Opus 4.7 and Claude Opus 4.6
- Sonnet: Claude Sonnet 5.5, Claude Sonnet 5 and Claude Sonnet 4.6
- Haiku: Claude Haiku 5.5

The feature is in beta and concerns batch requests. The synchronous Messages API has its own maximum output, which for Claude Opus 5 and Claude Haiku 5.5 is 128K tokens. Check your exact model version against the list, since support is stated per version.